**Stopping early when required tools are absent**

A marketplace slash command for Claude Code can verify its required tools before doing any work. It loops over the tools, appends every one that fails `if ! command -v $tool > /dev/null` to a variable, and halts when that variable is non-empty:

```markdown
if [ -n "$MISSING_DEPS" ]; then
  ❌ ERROR: Missing required dependencies:$MISSING_DEPS

  INSTALLATION:
  - git: https://git-scm.com/downloads
  - jq: https://stedolan.github.io/jq/download/
  - node: https://nodejs.org/

  Install missing tools and try again.

  Exit.
fi
```

The user sees what is missing and where to get it. This check, with git, jq and node as its tools, is shown in `marketplace-considerations.md` from the command-development skill in anthropics/claude-plugins-official.